After a cleanup in Microsoft Entra, several people at a logistics company report that Claude shows "Failed to call tool" when they ask about their calendars. With the Microsoft 365 connector for Claude, this error can mean that a permission was selectively revoked in Microsoft Entra.

There are two ways forward, depending on whether the company wants that permission back. If the removal was deliberate, members can turn off the corresponding tool in their Microsoft 365 settings, which suppresses the error. If it was a mistake, an admin restores the permission by repeating the manual admin consent steps in Microsoft Entra ID.

Repeating admin consent grants the connector's full current permission set, write permissions included. An admin who had revoked any write permissions on purpose needs to revoke them again afterward.